A camera-rental shop has Claude write up returned equipment. The prompt is one paragraph of shop slang in which the steps appear out of order, and write-ups sometimes miss an item.

It helps to picture Claude as a brilliant new employee who lacks context on the shop's norms and workflows. The more precisely the developer explains the job, the better the result. A useful test is to hand the prompt to a colleague with minimal context on the task and ask them to follow it: if they would be confused, Claude will be too. Where order or completeness matters, the instructions belong in sequential steps, as a numbered list or bullet points.

```text
1. List each returned item from the clerk's notes.
2. Compare the list with the rental agreement and name anything missing.
3. Describe any damage.
4. State whether the deposit is refunded.
```